Optional workflows for discovering Qodo rules and administering standards are available in the Claude marketplace as a plugin. Two skills make up its contents, one named `qodo-get-rules` and the other named `qodo-manage-standards`. Anyone browsing the marketplace by category will find it under both Engineering and Code. The plugin's name is Qodo Standards.